**Q: My agent connects to more MCP servers every month, and it keeps getting slower and worse at its job. Can having too many tools actually hurt?**

It can. An MCP (Model Context Protocol) host application, such as an agent, may build up access to hundreds or thousands of tools as it connects to more servers, and naive tool management breaks down at that scale. Loading every tool definition into the model's context window upfront has three costs: it wastes tokens, it increases latency, and it degrades model performance.

A second habit makes this worse. If your agent passes large intermediate results through the model between sequential tool calls, that compounds the problem. The two patterns that address these issues are progressive discovery, which controls when definitions enter context, and programmatic tool calling, which controls how tools are invoked.